**What follows the signature check in the login pipeline?**

*Sketching our Sign in with Claude flow as boxes on a whiteboard. Box one is "verify ID token signature." Is box two "create session"?*

Box two is "check the ID token's claims." Anthropic signs each ID token with ES256 or RS256 so that your app can confirm the token is real, and once that signature passes, the app moves on to the claims, the fields that the token carries. The order is the same for every route to a passing signature: setting your library to ES256, switching the app to RS256 in the Claude Console, or verifying the signature yourself. Mark the whiteboard as beta too, since Sign in with Claude's behavior can change.